**Why an added folder can be read freely but edits may still prompt**

After you extend Claude Code's reach to another folder, reads there go through without prompts, with the network path check as the exception. Edits get no special pass: the session's current permission mode governs them, so Manual mode, for instance, asks before a file modification. This happens because an additional directory, whether added with `--add-dir`, `/add-dir`, or `additionalDirectories`, is treated under the same permission rules as the directory where the session began.